From booking accruals at one end to generating the profit and loss statement (P&L) at the other, the full close cycle is the ground covered by the Claude plugin called Finance. Along the way it helps with preparing journal entries, reconciling accounts, producing financial statements, analyzing variances, running month-end close and carrying out Sarbanes-Oxley (SOX) audit workflows. Its listing cautions that qualified financial professionals should review every output before it is used in reporting or filings.